The voice assistant in a smart kitchen speaker should say only Claude's answer aloud, starting with a chime when the answer begins. Reasoning must never reach the speech engine. The developer reads the stream event by event with the Anthropic Python SDK.

The answer arrives in a text block. A `content_block_start` event with `event.content_block.type` equal to `"text"` marks its opening, which is the cue for the chime. Its content comes in `content_block_delta` events whose `event.delta.type` is `"text_delta"`, with the words in `event.delta.text`.

```python
with client.messages.stream(
    model="claude-opus-5-6",
    max_tokens=64000,
    messages=[{"role": "user", "content": "What can replace buttermilk?"}]
) as stream:
    for event in stream:
        if event.type == "content_block_start":
            if event.content_block.type == "text":
                print("\n[chime]")
        elif event.type == "content_block_delta":
            if event.delta.type == "text_delta":
                print(event.delta.text, end="", flush=True)
```

Reasoning uses a different delta type, `"thinking_delta"`, so this check lets it pass unspoken.